Code that lists outputs the instant a Claude Managed Agents (beta) session stops working may see nothing at all. That result does not prove the agent produced no files. The fix is small: if `client.beta.files.list` in the Python SDK returns an empty list for the session, call it again once or twice. The cause can be a brief indexing lag of about 1 to 3 seconds, measured from the `session.status_idle` event to the moment output files become visible in the list.